# Code review: cutting cost in a Python coding agent on the Claude API

The pull request aims to reduce spend by keeping the output cap small. It uses the Anthropic Python SDK:

```python
import anthropic

client = anthropic.Anthropic()
response = client.messages.create(
    model="claude-opus-5-5",
    max_tokens=1024,
    messages=[{"role": "user", "content": "Fix the failing test."}],
)
```

**On `max_tokens=1024`.** Please test a higher cap on our evaluation. In Anthropic's tests, raising `max_tokens` to 64,000 did not increase cost per solved task. One coding benchmark solved up to 57 points more tasks and another showed no gain. A higher cap is a quality lever and brings no saving.

**On reducing output.** Ask for shorter answers in the prompt. That cut output tokens by 39% and cost by about 13%, with quicker responses and no quality loss. Audit the prompts against the current model too: audits saved 14% on both upgrades tested, needed fewer tool rounds, and lost no quality, with a gain on one.

**On effort.** Claude's effort level trades quality for cost and speed. On long coding tasks, `medium` cost about 30% to 52% less than `high`, and `low` about two thirds less. Scores can be up to 34 points lower depending on task and model, though one research agent lost 3.3. If our tests identify failures, re-run only those at higher effort. That approach cost about 40% less than all-`high`, with an equal or slightly better pass rate.

**On future model upgrades.** Test each one. Upgrades saved up to 40% on typical workloads and up to 87% per solved task on a coding benchmark, with no loss on SWE-bench Pro or Terminal-Bench 3. Two upgrades cost more in some tests, and Claude Fable 5.2 scored lower on one research benchmark.